# Worked example: turning on Enterprise Frontier Safeguards for a new workspace

An Organization Admin on Claude Models on Google Cloud (Anthropic managed) has access to Enterprise Frontier Safeguards (EFS, in beta) and a tested Cloud Storage bucket. The organization runs three workspaces and has no Legacy Zero Data Retention arrangement.

She starts on the Workspaces page of the Claude Console and creates a fourth workspace. A new one is called for even when others exist, and the Default Workspace can't use EFS at all. Had the **Enterprise Frontier Safeguards** card been selectable during creation, she could have configured everything there. It isn't, so she creates the workspace, opens the Data retention page, switches from **Organization** to the new workspace, and selects the card.

For storage, she picks her bucket under **Sealed Safety Data storage** and the identical bucket under **Safety Case and Transcript storage**. Leaving the second one empty would make the save fail, and after a successful save it can't be cleared while the workspace stays on EFS.

In a second tab she opens the Compliance page (platform.claude.com/data-controls/compliance) and confirms that the **Compliance API** toggle is on. It has to be on before any request and remain on, since requests sent while it's off might lack a Transcript even after it's enabled.

She isn't using her own key, so she skips **Encryption key** and saves once. That save switches Anthropic Human Review off for the workspace, where it stays under EFS. After the change takes effect, Anthropic's small, specialized team stops reviewing the workspace's new prompts and responses, and her team reviews Safety Cases. No requests have gone to the workspace yet; the first are test requests at the setup-check stage.